**Already using XML tags in my Claude prompts. What's the next step up?**

Combine them with other prompt engineering techniques. A reference answer in the evaluation set of the July 2024 Claude Cookbook guide "Retrieval augmented generation", from the Claude 3 era, says that this combination creates "super-structured, high-performance prompts" for Claude. It names two techniques. The first is multishot prompting, which means including examples in the prompt, wrapped in `<examples>` tags. The second is chain of thought, where Claude explains its step-by-step thinking, using `<thinking>` and `<answer>` tags. Another reference answer in the same set offers this sample instruction:

```
Before answering, explain your reasoning step-by-step in <thinking> tags
```